**Q: I just installed the Regulatory Legal plugin for Claude. Am I right that there's an interview I should run first, so it knows what we care about?**

Yes. The skill is called `cold-start-interview`, and the Regulatory Legal plugin's marketplace listing says to use it on a fresh install. The interview does three things: it builds your watchlist, it indexes your policy library, and it learns your materiality threshold, the bar that the plugin's digest is filtered by. The stated purpose is that "the monitor surfaces signal instead of noise." If you later want to change only one setting, the plugin's `customize` skill lets you do that without re-running the whole interview.